### Refactor swapped two lines in our session startup. Does it matter?

**Context:** A colleague moved the `user.message` send above the stream call in our Claude Managed Agents client (TypeScript), a basic streaming loop that answers custom tool calls. They say the order is cosmetic.

**Verdict:** Restore the original order. For this loop, open the event stream first and send the message once the stream is live:

```typescript
const stream = await client.beta.sessions.events.stream(session.id);
await client.beta.sessions.events.send(session.id, {
  events: [{ type: "user.message", content: [{ type: "text", text: "Run the tests." }] }],
});
for await (const event of stream) {
  // handle agent.custom_tool_use and status events
}
```

Your colleague may be thinking of the Managed Agents reference custom tool loop. That one reads the session history when it starts, and its `user.message` is sent before the loop begins.